Samira's documentation agent loads a formatting plugin, and the plugin's name appears in the loaded list, yet its hooks never run. Her health check only confirms that each expected name is in `plugins`, so it reports success.

The TypeScript Agent SDK reports load failures in the `plugin_errors` array of `SDKSystemMessage`, the initialization message. An entry describes one of two cases: a plugin that didn't load and is absent from `plugins`, or a plugin that loaded without one of its parts, such as its hooks file. Her name check cannot catch the second case.

```typescript
if (message.type === "system" && message.subtype === "init") {
  for (const err of message.plugin_errors ?? []) {
    console.error(err.plugin, err.message);
  }
}
```

The key is omitted when nothing failed, so the loop falls back to an empty array. `SDKSystemMessage` declares `plugin_errors` in Agent SDK v0.3.283 or later.